**The rate limit headers on my marketplace validation responses reflect 10 per minute, not the 300 I expected. Bug?**

That's intended. Responses from the Plugins API (Claude Enterprise organizations only) include `anthropic-ratelimit-requests-*` headers describing the limit that applies to the request. On marketplace validation, that is validation's own limit of 10 requests per minute, even though the call also counts toward the 300-per-minute read limit.

A refused request is different. Going over a limit returns `429 Too Many Requests`, and on a `429` those headers describe whichever limit refused the request. The `429` also carries a `retry-after` header, whose value is the number of seconds to wait before you send the request again.